**We're choosing a model for a pipeline that depends on mandatory tool calls. Which Claude models are off the table, and can a thinking config rescue them?**

Eight models reject forced tool use, meaning `tool_choice` of type `any` or `tool`: Claude Opus 5.6, Claude Opus 5.5, Claude Sonnet 5.6, Claude Sonnet 5.5, Claude Fable 5.2, Claude Fable 5.1, Claude Mythos 5.2 and Claude Mythos 5.1. They return a 400 error regardless of thinking settings, so no configuration gets around it. Every other model, Claude Opus 5 among them, accepts forced calls.

On those eight, use an alternative: leave `tool_choice` at `auto`, ask for the tool in a `user` message, and check the response for a `tool_use` block, because Claude might still answer without calling it.